To let sandboxed commands create user namespaces on Linux, a Claude Code user changes one value in `settings.json`. Anthropic warns that the change has a cost. Code started by a sandboxed command may end up running outside the sandbox, and for as long as the option is enabled, no restriction of the sandbox can be counted on. The option is `sandbox.allowNestedUserNamespaces`, and the value that enables it is `true`.